**Q: My understanding is that MultiVI just makes one shared embedding for RNA and ATAC, and that batch effects need some other tool. Correct?**

Only the first half is right. MultiVI, a deep generative model for multiome data (RNA-seq and ATAC-seq from the same cells), does learn a joint latent representation across the two modalities. Batch correction is also among its capabilities, though. The MultiVI reference in the scvi-tools skill of Anthropic's bio-research plugin lists four things the model does:

- It learns a joint latent representation across the RNA and ATAC modalities.
- It handles missing modalities, meaning RNA-only or ATAC-only cells.
- It enables batch correction across experiments.
- It supports imputation of missing modalities.